In Claude's Enterprise beta for group sharing, a project reaches a group in five steps: click "Share," enter the group's name in "Add people or groups," pick the result marked with a group icon and the label Group, set "Can view" or "Can edit," and confirm with "Share." Changes to access may need up to five minutes, and a group that just became visible may not show in the picker for a few minutes. Before any of this works, an admin has to enable "Share projects with this group" in that group's visibility settings.